**`allowManagedDomainsOnly`, `allowUnsandboxedCommands`, and repository settings**

`allowManagedDomainsOnly` and `allowUnsandboxedCommands` both affect how Claude Code treats a repository's settings files. With `allowManagedDomainsOnly` (which limits allowed domains to managed entries) set to `true`, Claude Code can ignore some sandbox entries in those files. The same can happen when `allowUnsandboxedCommands` (which permits retries outside the sandbox) is `false`, provided the `false` is set in managed settings or through `--settings`.